**Q: I'm new to the C# SDK. Can I list only the workspaces for certain user profiles?**

Yes. Listing workspaces gained a `user_profile_ids` filter in version 13.18.0 of the Anthropic C# SDK, released on 2026-12-07, so make sure your `Anthropic` package is at least that version.

Two other additions from 13.18.0 may matter for the same kind of administrative code. Workspaces got a new error code, `storage_capacity_reached`, which is worth handling if you branch on workspace errors. Organization skills analytics also gained a `plugin_id` field in that release.